**Provenance type `content_unavailable`**

`content_unavailable` is a `provenance.type` on Compliance API local session messages (Claude Enterprise, sessions run on users' machines), meaning the content cannot be returned. The message's `content` array is empty, and `provenance.reason` explains why with one of these values:

- `not_captured`: no content is available for the turn.
- `client_aborted`: the client disconnected or canceled before the response completed.
- `cmek_key_revoked`: reserved, not currently returned.
- `retention_elapsed`: the content aged past retention.
- `oversize`: a single message exceeded the per-message size bound, and the message is still returned.